**The `agent` field of a Managed Agents deployment**

The `agent` field of a `BetaManagedAgentsDeployment` object (Claude API, beta) refers to the agent that the deployment is a configured instance of. In the example response of the Unpause Deployment endpoint, it is an object holding the agent's ID, the type `"agent"` and a numeric version:

```json
"agent": {
  "id": "agent_011CZkYpogX7uDKUyvBTophP",
  "type": "agent",
  "version": 1
}
```